**`backups/` in Claude Code**

`~/.claude/backups/` contains earlier versions of `~/.claude.json`, the file with app state, account details, UI toggles, and personal MCP servers. Claude Code makes a copy when it rewrites that file and keeps the five newest, plus a copy of any version it couldn't parse. Backups still age out: past the `cleanupPeriodDays` cutoff, even the last copy holding your configuration is deleted. You are left with a new copy of the current file if it parses, holds your configuration, and is under 8 MiB.